**Q: After the tool loop ends I've got a list of content blocks, but my app needs a plain string to show the customer. What's the Cookbook's approach?**

The Claude Cookbook customer service agent recipe (April 3, 2024) scans the last Claude API response for the first block that has a `text` attribute:

```python
final_response = next(
    (block.text for block in response.content if hasattr(block, "text")),
    None,
)
```

This Python code runs once the response's stop reason is no longer `"tool_use"`. The second argument to `next` is the fallback, so `final_response` is `None` when the response contains no text block. In the sample run about customer C1, the extracted string was "The email address for customer C1 (John Doe) is john@example.com."